During a long campaign in a text-based fantasy game, Claude plays the narrator. A player types something that gets the streamed scene halted, then moves on to "I walk back to the inn," and that gets declined too. So does the next move.

The game resends its whole transcript to the Claude Messages API, including the turn that a safety classifier stopped. While a declined turn remains in the history, later requests to the same model keep getting refusals.

The game should check the stop reason when each stream ends. If `stop_reason` is `"refusal"`, it takes that turn out of the stored transcript before the next request. In Python, where the player's declined move is the last item in the `messages` list, `messages.pop()` removes it. The half-written scene on screen is replaced with a notice inviting the player to rephrase.